Silence from a Claude Managed Agents (beta) webhook endpoint doesn't mean that nothing changed. The endpoint may have been disabled when the event was emitted, and there is no replay. The event's type may have had no subscriber then, and there is no backfill. Or the final attempt may have failed, which drops the event with no queue and no notice. Because webhooks are not a durable log, code that needs every transition should list or fetch the resource through the API to reconcile.